Before an agent that touches regulated data ships, someone has to answer where its model requests run. A proxy rule or a runbook entry can state an answer, but it leaves the guarantee outside the system that does the enforcing. Claude Managed Agents, a beta feature, lets the agent definition carry the answer: a pinned geography that is checked against the workspace's residency policy and applied turn by turn. The setting that does this is `inference_geo`, inside the agent's `model` config, written `model.inference_geo`.